# Troubleshooting Multi Round-Trip Requests in MCP

These entries cover the ephemeral workflow of Model Context Protocol proposal SEP-2322 (created 2026-02-03, status Final, with the current specification authoritative for later changes). A server sends an incomplete response called `InputRequiredResult`, and the client retries, echoing the server's opaque `requestState` string if one was sent.

**The server keeps writing to the SSE stream after the incomplete response.** This violates the proposal. On a stream, the `InputRequiredResult` has to be the last message, and the server MUST NOT send more after it. Returning it as a standalone response is also allowed and is the encouraged option.

**The client retries without the requested answers.** Immediate retry is permitted only when the result lacks `inputRequests`. If the field is there, the client MUST construct that input first.

**During a rolling upgrade, an unneeded input response arrives.** A newer server version may see "google_login" although it now uses "microsoft_login". The surplus answer doesn't matter. On the third tool call the client supplies "microsoft_login" and echoes `requestState`, and the server joins that new response with the "github_login" answer saved in the state to finish the call.

**The server acts on altered state.** Clients are untrusted intermediaries, so servers MUST validate `requestState` whenever a request includes it. Values decoded from plaintext state MUST get the same validation as any other client-supplied data.

**One user's state is accepted from another account.** This is the replay or hijacking attack, in which an authenticated attacker resends state issued to a different user. Whenever the state holds user-specific data, the server MUST bind that data cryptographically to the original user and MUST confirm that the state matches the currently authenticated user.